Claude learns the outcome of a click or typed text from what the application sends back, and a plain `OK` shows nothing of the desktop. To look at the result before planning further, a model such as `claude-opus-5-6` using the computer use toolset (`computer_toolset_20260801`) usually ends a batch, meaning several `tool_use` blocks in one response, by requesting an image of the screen. The member tool it calls is `screenshot`, so a common sequence is `left_click`, `type`, `screenshot`. Some batches end differently, and an application should handle that case too.